A personal AI value document, as assigned in Claude Academy's AI Fluency for K-12 Educators course, is a short statement of an educator's intentions, principles, and boundaries for AI use. It should capture two specific things: the 2–3 rules the educator wants to hold themselves to, and the one kind of work they will always do themselves.